A rising score can look like a win even when the only thing that moved was an artifact of faulty measurement, and the Claude-powered app gained nothing worth shipping. That result leaves a team worse off than if it had skipped the tuning entirely. The fact that an eval runs does not rule the problem out. For this reason `/claude-api hillclimb`, the flow of repeated eval runs and code changes, has a prerequisite step of proving the eval harness trustworthy before the first round is spent.